Nine-character CUSIPs, weights written as fractions that sum to 1.0 against each account's value, and no mixing of weights with market values inside one account: these three rules shape the holdings sent to a portfolio analytics platform such as BlackRock Advisor Center when a new portfolio is saved. The governing instruction is to follow what the platform's own tool documents. It appears in `/pre-meeting`, the client meeting prep skill in Anthropic's Claude for Financial Advisors plugin.